Suppose a chunk ranks first in semantic search (index 0) and fourth in BM25 keyword search (index 3). With the default weights in the Claude Cookbook's contextual retrieval guide (September 13, 2024), its Python scoring gives `0.8 * (1 / 1) + 0.2 * (1 / 4)`, or 0.85. Had BM25 not returned the chunk, only the 0.8 term would count. The general form is `semantic_weight * (1 / (index + 1))` plus `bm25_weight * (1 / (index + 1))`, using list positions instead of similarity or BM25 scores. The technique is weighted Reciprocal Rank Fusion, applied in `retrieve_advanced`.